The default Privacy Impact Assessment template in the pia-generation skill (privacy-legal plugin, Anthropic's claude-for-legal repository) opens with an executive summary and continues through seven numbered sections: 1. Description of processing, 2. Lawful basis, 3. Data flow, 4. Privacy policy consistency, 5. Risks and mitigations, 6. Data subject rights, and 7. Recommendation. The template is used only when the team's own seed PIA structure was not captured in the plugin's configuration.